An expiry date, shown with the amount under Promotional credits on the Claude Console Billing page, is the deadline for spending Claude API credits already received from a Claude Max, Ultra, or Team plan. That deadline still applies if the subscriber leaves the plan, so the remaining balance stays usable until then. No new credits arrive once the plan ends. This is the outcome for a cancellation, a refund, or a downgrade to an ineligible plan.